**`web_search` tool definition in the beta Messages endpoint**

`web_search` is the name of the web search tool in the Claude API beta Messages endpoint (`POST /v1/messages`). A definition pairs that `name` with a versioned `type`, such as `"web_search_20250305"` or `"web_search_20260209"`. The model uses the name when it calls the tool, and the same name appears in `tool_use` blocks.

```json
{"type": "web_search_20250305", "name": "web_search"}
```